For a command-line helper that lets a game studio ask Claude about its level design notes, a Go developer wants the shortest working path from a text file on disk to something stored on Claude Platform.

The Claude Files API handles that upload. In the Anthropic Go SDK the pattern has three steps: open the file, defer closing it, and pass it to `client.Files.Upload` inside `anthropic.FileUploadParams`.

```go
f, _ := os.Open("./upload_me.txt")
defer f.Close()

meta, err := client.Files.Upload(ctx, anthropic.FileUploadParams{
    File: anthropic.File(f, "upload_me.txt", "text/plain"),
})
```

The opened file serves as the `io.Reader` that the `File` field takes, and `anthropic.File()` adds the filename and content type for the multipart encoding. The call returns metadata in `meta`. No beta header is involved, since the Files API is out of beta, but the SDK must be version 1.65.0 or later.